A recipe-book generator shows readers Claude's text as it arrives. When a long answer pauses mid-paragraph, the developer tries to decode the token returned by the API, hoping to display the unfinished words.

That approach cannot work. The token comes from Resumable Messages, the Claude API beta feature (header `resumption-2026-10-08`) that lets one assistant turn span several requests. This resumption token is opaque: its holder has no way to read the output inside it. The app uses it by sending it back with the complete blocks so that Claude continues.

The unfinished text is available elsewhere. When a response stops inside a block, `content` omits that block. Unless the stop is a `refusal`, the app can show the partial output by reading `incomplete_content` or the block's stream events.